Kenji builds an internal chat front end on top of Claude Code through its SDK. His interface has user message replay switched on, and he wanted commands that had been queued to come through as replayed events too, so that his display could account for them.

Claude Code 2.1.19 added this to the SDK. It replays `queued_command` attachment messages as `SDKUserMessageReplay` events. The replay has one condition: it happens when `replayUserMessages` is enabled. Three names are involved. `queued_command` is the kind of attachment message being replayed, `SDKUserMessageReplay` is the event that carries the replay, and `replayUserMessages` is the option that must be on. Since Kenji already had `replayUserMessages` enabled, moving to 2.1.19 meant his code could handle those messages as `SDKUserMessageReplay` events.